# Model coverage and data handling of search results

Retrieval-Augmented Generation (RAG) applications supply a model with passages from their own documents. On Claude Platform, the `search_result` content block is a format for those passages: it holds a source, a title and an array of text blocks, and citations in the response carry the source and title back to the application.

Two properties of the feature are easy to confuse, because one is unconditional across models and the other is not.

## Model coverage

Availability has no model exception. Any model can receive `search_result` blocks, from `claude-haiku-4-5-20251001` to `claude-opus-5-6`.

## Data handling

The feature has a status under two data handling arrangements:

| Arrangement | Status of search results |
| --- | --- |
| Zero data retention | Eligible, with restrictions that apply to Covered Models |
| HIPAA readiness | Eligible |

The qualification in the first row is where models start to matter. A model's support for search results does not remove the zero data retention restrictions that apply when it is one of the Covered Models. An accurate statement of that eligibility therefore always includes the restriction.

## Endpoint scope

Both statuses are tied to a named endpoint: `/v1/messages` with a `search_results` source. That is the one applicable endpoint listed for the feature's zero data retention and HIPAA eligibility. The spelling differs slightly between contexts. The endpoint scope uses the plural `search_results`, while the `type` value of an individual content block is the singular `search_result`.